**Worked example: a market-sizing slide under the Pitch Agent formatting standards**

Suppose a pitch deck needs a slide with a current TAM (total addressable market), a CAGR (compound annual growth rate), a projected market size and a chart from Excel. The formatting standards in the pitch-deck skill of the Pitch Agent plugin, part of Anthropic's `anthropics/financial-services` GitHub repository, would shape the slide as follows.

*Starting from the template.* The slide takes the template's brand colors and font family, matches its existing spacing conventions and follows its section structure.

*Arranging the metrics.* The standards suggest considering a display of how the values relate instead of a static list. Here the TAM could sit on the left and the projection on the right, with the CAGR between them, so that the spatial arrangement shows the logical flow. The primary metrics get a larger font and their labels a smaller one. An arrow, chevron or connector can show the progression from one value to the next.

*Drawing the arrow.* If an arrow is used, it is a PowerPoint shape object, made with PowerPoint's shape tools or through XML shape elements. Text-based arrows such as → or ⟹ should not appear in the final presentation. The skill's `xml-reference.md` file covers the XML implementation of arrow shapes.

*Placing the chart.* The dimensions of the target area are identified first. The chart is then pasted, immediately resized to fill that area, and checked so that all text remains readable. Legend position and axis labels are adjusted last, if needed.